# Questions and answers: getting more from a design Skill in Claude

These questions assume that you have a design Skill, a package of instructions and reference files that Claude applies to visual work, in your Claude Skills library.

**How can I tell what the Skill contributes?**
Request a before and after. Ask Claude for something like a quarterly performance dashboard, shown both as the initial functional version and as the elevated result, and compare them.

**Is it only for new work?**
No. A design Skill can evaluate and enhance work that already exists, and Claude can recreate the output using the techniques in the Skill.

**What if that work is in Google Drive?**
Skills operate alongside tools that are enabled through MCP connectors. If Google Drive is connected via MCP, Claude can be asked to pull a presentation from your Drive and improve it with the design Skill.

**Can it cover my industry?**
You can expand it. Adding vocabulary for a specific area, your own quality standards and specific examples gives Claude a clearer understanding of the output you want. Data visualization techniques such as chart styling and dashboard layouts are one possible addition, and financial design exemplars for someone working in fintech are another.

**Is the Skill fixed once it's created?**
It can evolve through use. Several applications in, you may notice a steady preference for bolder color choices, tighter information density or particular typography. Put that feedback into the skill file itself. New quality gates and screenshots of work you love, added as reference examples, personalize it further.